Amara, an admin on a Claude Enterprise plan, is tidying up model access on a weekday afternoon. Two things bother her. She fears leaving some custom role with nothing to run, and a developer reports that his open Claude Code session still lists a model she disabled ten minutes ago.

On the first point, organization model restrictions (Claude Code v2.1.187 or later) can't lock anyone out completely. Haiku models are always available and can't be disabled, which leaves every member at least one usable model.

The second point is a matter of timing. A change to access applies to new requests within about a minute. The `/model` picker lags behind, showing the change only the next time a session starts. The developer's stale list therefore doesn't mean that Amara's change failed, and starting a new session brings his picker up to date.